**I'm new to Anthropic's bio-research plugin and just finished brainstorming with its Intuition Pumps skill. What should the first page of my write-up contain?**

The write-up is called the Problem Ideation Document, and its first page, Core Idea, has six items:

1. **Title:** a concise name for the project.
2. **The Question:** the biological question being asked.
3. **The Approach:** how that question will be answered.
4. **What's Novel:** the unique angle.
5. **Why It Matters:** the potential impact.
6. **Intuition Pump(s) Used:** which of the skill's ideation prompts led to the idea.

The last item refers to the named prompts that the skill offers, such as "Make It Systematic" or "Pick a New Axis." Claude produces the document, which runs to two pages in all.